Listing the controls that fall short of their recommended value cannot rely on the pass result alone in Claude Platform's Compliance API. Anthropic's sample Security posture response includes `directory_sync_enabled` with `current_value` "Off" against `desired_state` "On", and its `rating` is still `passed`. The explanation is `failed_check_accepted_risk`: the automatic check fails while an accepted risk is in effect. Reasons like that one are reported in `status`, from which `rating` follows.